A company's first in-house counsel has just installed a contract review plugin and wonders how it could know her fallback positions or who approves exceptions. The Claude for Legal plugins from Anthropic are reference templates, and the way to customize one is its cold-start interview, the first thing to run in any plugin.

The interview asks how the practice works, reads the seed documents she supplies, and writes a practice profile. Every other skill in the plugin reads from that profile, which is why the interview comes first. For commercial contracts the command is:

```
/commercial-legal:cold-start-interview
```

The repository's README says that running it with five signed MSAs (master services agreements), a playbook and an escalation matrix makes the review skills noticeably sharper.